**A pairing session: four loose ends in a chart-reading agent**

Priya and her mentor, Tomás, were preparing an agent for the move from Claude Opus 5.5 to Claude Opus 5.6, which launched on December 21, 2026.

"One of our MCP tools returns chart images through the MCP connector," Priya said. "How does Claude get to see them?"

Tomás pointed to a beta that launched on December 18, 2026. "Send the `mcp-client-2026-11-21` beta header. Claude then receives the images that the tool returns, and the response carries them in the `mcp_tool_result` block."

She moved to the side panel, which printed the thinking summary live. "That needs another progress indicator," he said. "On Claude Opus 5.6, summaries arrive after the reasoning ends. One candidate is thinking titles, short status lines about what Claude is working on while it thinks. They launched in beta on December 21, 2026, for Claude 4 and later models. On a streaming request, set `thinking.display` to `"titles"` and send the `thinking-display-titles-2026-12-01` beta header. The titles come in place of the summary."

Priya then showed a helper that rewrote earlier messages between turns. Tomás flagged it: code written for Claude Opus 5.5 can break on Claude Opus 5.6 if it edits a conversation's system prompt, tools, or earlier messages. He asked her to work through the Claude Opus 5.6 migration checklist before switching.

The last item was their strict tool calls. "On models later than Claude 5.5, a response with strict tool calls or structured outputs can stop with `schema_enforcement_failed`," he said. "Anthropic announced that stop reason on December 21, 2026, and called it rare. It means the output didn't match our schema. We handle it in code and update the SDK before the switch."